**Image-to-JSON conversion with Claude**

JSON extraction from images is a use of Claude's vision capability in which unstructured information becomes structured output. The Claude Cookbook transcription recipe (`claude-opus-5-5`, Anthropic Python SDK) sent an org chart image with the prompt "Turn this org chart into JSON indicating who reports to who. Only output the JSON and nothing else." The result was nested JSON under a top-level `President` key, using `name`, `title` and `directReports` fields. One manager entry looked like this:

```json
{
  "name": "Alice Johnson",
  "title": "Manager"
}
```